**I built a tracer provider but never connected it to `AnthropicClient`. Did I skip a step?**

*The `tracerProvider` variable just sits there unused and it's making me nervous.*

Nothing is missing. The Anthropic C# SDK has no tracer-provider option, so an `AnthropicClient` is never handed one. The link is the source name: every OpenTelemetry tracer provider that calls `AddSource` with `com.anthropic.sdk.csharp*` receives the SDK's spans.

```csharp
using var tracerProvider = Sdk.CreateTracerProviderBuilder()
    .AddSource("com.anthropic.sdk.csharp*")
    .AddConsoleExporter()
    .Build();

AnthropicClient client = new();
```

The client here is created with no arguments, and its Claude API calls still produce spans for this provider. If the process has several providers that add the same source, all of them get the spans. Register the provider before the first call that should be traced.